A contributor to Anthropic's small-business plugin is writing the message a yoga studio owner will read after setup, plus the stored note of which tools she uses. The name his code received carries a technical prefix that would mean nothing to her.

That prefix comes from Cowork, which registers the plugin's declared connectors under the plugin's name, as in `small-business:trello`. The plugin's `shared/connector-neutrality.md` treats identity as the product, not the registration, so owner-facing text names the product: "Trello," never `small-business:trello`.

The same holds for what is saved. The `Connected tools` line in the business context, the plugin's stored information about the business, holds product names only. The stated reason is that a later skill then never inherits a registration name. The contributor writes "Trello" both in the message and on the `Connected tools` line.